Renée's agency rolled out the desktop app last quarter and is now adding the terminal tool to the same laptops. She wants the rules that the desktop app supplies to keep counting once the new device settings arrive.

The key for that is `parentSettingsBehavior` in Claude Code's managed settings for Claude for Government, and it is meant for devices that also run Claude Desktop:

```json
"parentSettingsBehavior": "merge"
```

Where the managed settings govern Claude Desktop's sessions, `"merge"` layers the policy that Claude Desktop supplies underneath them, and that policy includes Code's sandbox. If Renée leaves the key out, Claude Code can ignore Claude Desktop's policy. It sits at the top level of `managed-settings.json`, beside the required `forceLoginMethod`, `forceLoginGatewayUrl` and `env`. The Claude Code command-line tool is in early access in Claude for Government.